A new coordinator at a family services nonprofit notices that a colleague's Claude project is visible to the whole organization, and asks the account Owner, Gareth, whether something is broken. Nothing is. On Claude Team and Enterprise plans, project sharing and public projects are both allowed by default, so a staff member can make a project visible to everyone in the organization.

For most organizations that default is fine. Anthropic's nonprofit guidance names one case for changing it: if teams handle confidential casework, turn Public projects off. Gareth finds the setting under Organization settings > Data and privacy, where whether projects can be shared and made public is controlled. A colleague with only the Admin role couldn't make the change, because it takes an Owner or the Primary Owner.